# Code review: curl tests for a connector's upload tool

The change adds tests for `save_to_folder`, an MCP tool that receives files from Claude through the experimental `io.modelcontextprotocol/files` extension. The reviewed request body is the second call of an upload:

```json
{"jsonrpc": "2.0", "id": 2, "method": "tools/call", "params": {
  "name": "save_to_folder",
  "requestState": "...",
  "arguments": {"folderId": "fld_8c1a", "file": {
    "id": "file-1", "name": "Q3 report.pdf",
    "mimeType": "application/pdf", "size": 41204133}},
  "_meta": {
    "io.modelcontextprotocol/protocolVersion": "2026-07-28",
    "io.modelcontextprotocol/clientInfo": {"name": "test", "version": "1"},
    "io.modelcontextprotocol/clientCapabilities": {"extensions": {
      "io.modelcontextprotocol/files": {"upload": {}, "download": {}}}}}}}
```

**Approved.** The body repeats the first call, moves `id` from 1 to 2, and carries the server's `requestState` next to `name`. This call runs the tool and returns its result.

**Assert the HTTP status.** The test ignores it. Results belong under status `200`, because Claude might treat a result under any other status as an error or not read it.

**Add refusal tests.** Each one begins with a new first call and confirms that the tool didn't run:

| Case | Expected response |
| - | - |
| An argument changed, or a different user | `-32602` |
| One letter of `requestState` changed in the middle or 10 places from either end | `-32602` |
| Token missing or made up | `401` |
| File never uploaded, or bytes of another size | `isError: true` |
| First call's declaration lacks `upload` | `-32021` |

**Cover repeats.** If running this tool twice is unsafe, two more tests are needed. Resending a second call that already succeeded must return `-32602`. Sending two copies simultaneously must run the tool once, and the other copy gets `-32602` or `isError: true`.